**My app reads spreadsheets and slide decks and runs on Claude Fable 5. Was Claude Fable 5.1 only better at coding, or would my use case have gained too?**

Yours is one of the areas where it improved. Claude Fable 5.1 is stronger than Claude Fable 5 at knowledge work with documents, spreadsheets and slides. The gains also cover long-running agentic coding, multistep research, vision, long-context retrieval and computer use. It succeeded Claude Fable 5 in the same tier and kept the per-token price of $10 input and $50 output per million tokens. The upgrade does include three breaking API changes, covering forced tool use, model-bound thinking blocks and edited history, and `claude-fable-5-2` is now preferred for new work.